**Glossary: values to read before acting in Claude Enterprise user management**

Several short values in Claude Enterprise (claude.ai) user management tell an administrator what state something is in. They come from Admin API responses and from the organization's activity records.

**`status`** appears on an invite, the object that represents an emailed invitation to join. `GET /v1/organizations/invites` returns invites that are `pending`, `accepted` or `expired`, mixed together and ordered newest first.

**`statuses[]`** is the query parameter that filters that list. It holds one state at a time, as in `statuses[]=pending`, and is repeated to ask for more than one.

**`source_type`** appears on a group. The value `"direct"` marks a group that the enterprise made for itself, either through the API or in claude.ai organization settings (`https://claude.ai/admin-settings`), and all group endpoints accept it. The value `"scim"` marks a group that the identity provider provisioned, which the API can read but not modify.

**`org_user_trusted_devices_revoked`** is the event written when a member is signed out everywhere. The Admin API's sign-out request (in beta) and the **Sign out everywhere** action on the Members page produce this same event. A completed sign-out is in the audit log export, which owners download in claude.ai. Organizations that have the Compliance API also see it in the Activity Feed, where it includes counts of the trusted devices and the sessions that the request ended.

**`completed`** is set to `false` on the Activity Feed entry for a sign-out request that stopped partway. The audit log has no entry for such a request, so the Activity Feed is the only one of the two records that shows it, and only for organizations with the Compliance API.